# Design note: a broad encouraged list backed by human review

Claude Academy's example AI use policy for nonprofits on Claude Team or Enterprise opens its second section with what staff should use Claude for and keeps the prohibited list short. A long list of limits reads as a warning, and staff then stop using the ask-first route, where they bring higher-stakes work to the policy owner.

The encouraged list is wide. In the organization's Claude account, staff may work with donor and supporter names, contact details and giving history; with program and client data that is aggregated or stripped of identifiers; and with internal operations such as budgets, spreadsheets, process documentation, planning and translation. Two standing rules accompany all of it. Names and identifiers are omitted when the task doesn't need them, and a person reviews anything before it goes outside the organization.

Review has its own section, required in every version of the policy: a staff member checks whatever AI produces before it is sent externally, published, or used to decide something about a person. Because checking well takes practice, the example text has staff who use AI complete the AI Fluency for nonprofits course in their first 30 days. The course calls this skill Discernment.

The policy's drafting follows the same pattern. An Owner pastes anonymous staff check-in responses into the organization's Claude account, which is allowed before the policy is signed, and has Claude draft the tier lists and the tools section in staff's language. Four fixed rules go into the prompt: no client health or disability records, human review before anything external, no impersonation, and no personal AI accounts for work. The Owner and the signer review Claude's draft before it becomes policy text.